**Q: I'm new to GitHub Actions. What does a simple step look like if I want Claude Code Action to do a task on its own?**

A basic automation step names the action in `uses:` and sets two inputs under `with:`. The `prompt` input holds the task instructions, often written as a multi-line YAML block introduced by `|`. The `anthropic_api_key` input reads your key from a GitHub secret named `ANTHROPIC_API_KEY`.

```yaml
steps:
  - uses: anthropics/claude-code-action@v1
    with:
      prompt: |
        Update the API documentation in README.md to reflect
        the changes made to the API endpoints in this PR.
      anthropic_api_key: ${{ secrets.ANTHROPIC_API_KEY }}
```

Because this step includes a `prompt`, Claude Code Action runs in automation mode and executes immediately, without waiting for someone to mention @claude in a comment.